Using Claude Code in VS Code, a student named Noor sees a reply containing a Claude sign-in address. It appears as text showing the address and does not open in her browser. She suspects a broken extension.

The behavior is intended. Claude Code 2.1.319 changed VS Code so that links in Claude's replies that point at Claude sign-in, connector or API addresses show as text with the address, instead of opening in the browser.

Her mentor, who works in a very large workspace, benefits from another VS Code change in that release. The chat panel's diagnostics tool was improved for large workspaces in three ways: it leaves out files with no problems, it returns compact JSON, and it accepts an optional minimum severity.